**Q: My understanding is that NCDs vary from state to state, so I have to find my own state's version. Is that how it works with the CMS Coverage connector?**

No. National Coverage Determinations (NCDs) are national-level Medicare policies that apply uniformly across all states, so there is no separate state version to track down. The CMS Coverage MCP connector searches them with `cms_search_ncds`, according to the Healthcare MCP Tool Reference in the Prior Authorization Review Skill of Anthropic's anthropics/healthcare repository. The regional policies are a different document type, Local Coverage Determinations (LCDs), which come from Medicare Administrative Contractors. Those are searched with `cms_search_lcds`, which can filter by state or contractor.